A parking app rewords garage notices into short push notifications. To keep replies cheap on Claude Opus 5, the developer switched off the model's reasoning. On Claude Fable 5.2 the same request fails with a 400 error, and trying a lower effort setting with the field still present changes nothing.

The rejected field is `thinking: {type: "disabled"}`. Claude Opus 5 accepts it at an effort level of `high` or lower. Claude Fable 5.2 refuses it at every level, since adaptive thinking, where the model decides when and how much to think, is always on.

Three edits fix the app. Delete the field. Choose a lower effort level, which is the way to control token spend on Claude Fable 5.2. Then review `max_tokens`: it covers thinking plus response text, so a value sized for a two-line notification may now be too tight.